A mobile developer has to call an in-house payments library for the first time. Other teams at his company have surely done it already, and he would like to see their code before writing his own.

The find-examples skill, part of the Glean plugin for Claude, fits the need. It finds usage examples of an API, library or code pattern across internal repositories. Its intended moment is the one he is in: looking for how other teams use an internal API, library or pattern before implementing something new. Because it looks across internal repositories, it suits a library that his own company wrote. He adds the Glean plugin to Claude, names the payments library and asks how other teams use it.